**Getting a Claude plan and seat count recommendation**

A customer who wants a recommended plan and seat count for their team can get one through a chat: they describe their needs, reply to a few follow-up questions, and receive answers on pricing, security and data before the recommendation. Anthropic placed this chat where customers were already asking questions, namely the Contact Sales and Pricing pages, the Claude.ai product and its emails. The chat is Anthropic's buying agent, which sales development leader Carl Johnson wrote about in September 2026.